# Briefing: narrowing a high-volume group in TRES Finance rollup discovery

Discovery is the core analysis of the tres-rollup-rules skill, which ships in the TRES Finance plugin for Claude Code and proposes rules that consolidate repetitive sub-transactions. It has two movements: aggregation queries locate the (wallet, asset, direction) groups with the most repetitive volume, and further queries drill into discriminating filters, meaning optional conditions that narrow a rule. This briefing covers the second movement.

For every significant group, the skill has Claude break the volume down by method:

```graphql
query DrillMethod($ts_Gte: DateTime, $ts_Lte: DateTime, $belongsTo_In: [ID], $asset_In: [ID], $balanceFactor: Float) {
  subTransaction(
    timestamp_Gte: $ts_Gte, timestamp_Lte: $ts_Lte,
    belongsTo_In: $belongsTo_In, asset_In: $asset_In, balanceFactor: $balanceFactor,
    excludeRollups: true,
    groupBy: ["tx__method_id"],
    aggregations: [
      { field: id, function: COUNT, alias: "count" },
      { field: amount, function: AVG, alias: "avgAmount" },
      { field: amount, function: MAX, alias: "maxAmount" }
    ]
  ) {
    groupedAggregations { groupKey results { alias value } }
  }
}
```

Each method comes back with a count, an average amount and a maximum amount. An optional second pass uses the same shape with `groupBy: ["type"]` to show whether a single sub-transaction type dominates, and it helps only when a `subtxType` rule is planned.

Other `subTransaction` filters can narrow a query further:

- A single method is selected with `tx_MethodId: String`.
- Amount bounds use `amount_Gte` and `amount_Lte`.
- Fiat bounds use `fiatValue_Gte` and `fiatValue_Lte`.
- Senders are matched by `sender_Identifier_In: [String]` and recipients by `recipient_Identifier_In: [String]`.
- The date window uses `timestamp_Gte` and `timestamp_Lte`, as in the query above.